Developers keep asking Renee why Claude can't operate their browsers. She holds the Owner role in her company's Claude Enterprise organization, which has HIPAA enabled, and she doesn't remember turning anything off.

She didn't. In Enterprise organizations that have HIPAA enabled, Claude in Chrome, the browser extension that Claude Code uses for browser automation, is off by default. An Owner can turn it on in **Organization settings > Claude in Chrome**.

Before changing the setting, Renee should weigh one limit: the organization's Business Associate Agreement (BAA) with Anthropic doesn't cover data sent to third-party sites through Claude in Chrome. Anthropic's HIPAA Implementation Guide lists the Eligible Services. Her switch also has no effect inside Claude Code if the organization has Zero Data Retention (ZDR) enabled for Claude Code, because Claude in Chrome isn't available there.